**I want to show ThoughtSpot content inside my web app, and I assumed `get-rest-api-reference` was the Spottercode piece for that. Am I looking in the right place?**

A different item is listed for that job. In the ThoughtSpot Spottercode plugin, embedding is the subject of `get-visual-embed-sdk-reference`, which gives guidance for embedding ThoughtSpot content in web applications using the Visual Embed SDK. The item you named, `get-rest-api-reference`, is described as guidance for working with the ThoughtSpot REST API v2. Both are included in the same plugin on the Claude marketplace, along with `get-developer-docs-reference` and the Spottercode connector.